**Code review: sharing an MCP server through Claude Code's project scope**

Priya proposes this command to give her team the tools of a Python MCP (Model Context Protocol) server named `rooms`. She copied it from her personal setup and changed the scope:

```bash
claude mcp add --env ROOMS_API_KEY=YOUR_KEY --scope project rooms -- \
  uvx --from "mcp[cli]==2.4.0" mcp run /path/to/server.py
```

**Comment 1: drop `--env`.** That option writes the API key into the file that the scope uses. At project scope the file is `.mcp.json`, which the team commits, and anyone holding the file can read the key. `--env` suits `--scope user`, where the key goes to `~/.claude.json` in your home folder, outside the repository. For the shared entry, edit `.mcp.json` so that the `env` field names the variable, as in `"env": { "ROOMS_API_KEY": "${ROOMS_API_KEY}" }`, and have each teammate set `ROOMS_API_KEY` in the shell before starting Claude Code.

**Comment 2: make the path relative.** A full path is right at user scope, where the command must work from any project folder. Here, Claude Code runs the command on each teammate's computer at every session start, and teammates clone to different locations.

**Suggested version,** run in the repository's root folder, followed by a commit of `.mcp.json`:

```bash
claude mcp add --scope project rooms -- \
  uvx --from "mcp[cli]==2.4.0" mcp run path/to/server.py
```

**Comment 3: moving your personal entry.** Your existing user entry can't be switched to project scope in place, because the scope is fixed once a server is added. If you want `rooms` at project scope in place of user scope, run `claude mcp remove rooms --scope user` and then the suggested command.